After adding or removing an MCP (Model Context Protocol) connector, a user of Anthropic's commercial-legal plugin can have the change picked up without going through setup again. The plugin tests once more whether Slack, document storage, e-signature and the CLM (contract lifecycle management system) are available, then refreshes the `## Available integrations` section of `~/.claude/plugins/config/claude-for-legal/commercial-legal/CLAUDE.md`, skipping the interview. The command runs the cold-start-interview skill from anthropics/claude-for-legal with one flag:

```
/commercial-legal:cold-start-interview --check-integrations
```